**Advice column: "I inherited an MCP tunnel on Docker Compose and want it off my server"**

*Our Claude Enterprise organization has an MCP tunnel whose stack runs under Docker Compose on a server I now look after. What do I type to get rid of it?*

Before typing anything, rule out three cases. Should another cluster or host go on serving this tunnel, the procedure you want is removing one cluster or host, and the tunnel stays. A suspected compromise calls for the procedure for responding to a compromised MCP tunnel. And look at the tunnel's page in claude.ai: a **Beta** badge, a **Beta token**, or a missing **Connect tokens** section marks a research preview tunnel, for which you read "Upgrading from research preview" first.

If none applies, wait until an Owner or Primary Owner has removed the tunnel's connectors. Then, in the deployment directory, stop the tunnel client and remove the containers:

```bash
docker compose stop tunnel-client && docker compose down
```

Run `docker compose ls -a` next. Any other project it lists from this directory needs the same treatment, with `-p <name>` placed after both uses of `docker compose`:

```bash
docker compose -p <name> stop tunnel-client && docker compose -p <name> down
```

If the host's schedule has a daily renewal for this install, remove it at this stage too.

Leave the credentials alone until the Owner has revoked the tokens and archived the tunnel. After that, delete the `data/` directory:

```bash
sudo rm -r /path/to/mcp-tunnel/data
```

Write out the full path to your install's `data/`, because that protects other directories with the same name.